# Worked example: Claude Science on a Windows PC

Mara has turned on Claude Science (beta) on her paid Claude plan and wants analyses to run on her Windows PC through the Claude desktop app.

**Permission.** The app once asked whether Claude could use her computer, and she declined. Selecting **Allow for 30 days** at that prompt would have let code run there. Because she passed on it, she now opens **Settings > Desktop app** and switches on **Allow Claude access to this computer**.

**A notice.** Above the message box, the app shows **Code can't run on this computer yet**. She selects **See how to fix**. In her case the fix is the Windows-specific one: turn on **Virtual Machine Platform** in **Windows Features**, then restart the PC. Other causes call for reinstalling the app or updating the operating system. Until the problem is fixed, code runs in the cloud where the organization permits it.

**Memory.** A larger analysis later triggers **This analysis ran out of memory**. The app offers a button to raise the limit, in this case **Raise limit to 12 GB**. Mara waits for another job to finish before following the steps, since applying a new limit stops running jobs.

**WSL.** She also has Windows Subsystem for Linux (WSL) and wants to connect it as her own compute, meaning a machine added for Claude to run code on. She runs the **Add compute** command in the Ubuntu terminal and keeps that terminal open. Had this failed, connecting over SSH would be the alternative. For smaller jobs, the virtual machine on her PC is also an option.